Compare the programmatic tool calling model list for the Claude API with the one shared by Claude Models on Google Cloud (Anthropic managed) and Microsoft Foundry (hosted on Anthropic), and exactly one model separates them. Programmatic tool calling means Claude calls your tools from code inside a code execution container, through the Messages API. The extra model on the Claude API is also absent from the Claude Platform on AWS list, so it appears on one platform out of four. That model is Claude Mythos Preview.